Dropping is the cancellation mechanism in the Anthropic Rust SDK, the async client library for the Claude API that is currently in beta. When a program drops a stream, such as one opened with `client.messages().create_stream(params)`, the stream is cancelled. The rule is not limited to streaming: any other request that hasn't finished is cancelled the same way, by being dropped.

```rust
let stream = client.messages().create_stream(params).accumulate().await?;
drop(stream); // cancels the stream
```